While tidying up admin access after a reorganization, Carla tries to remove a colleague from her agency's Claude for Government administrators and finds that she can't. Single sign-on is connected, and this colleague is the only administrator whose address is at a verified domain. Carla's own address is not.

She has hit one of two safeguards on the tenant administrator list, the group with access to the tenant admin portal. The first always applies: the last remaining tenant administrator can't be removed, which keeps the tenant from losing all administrative access. The second applies once single sign-on is connected: the last tenant administrator whose address is at a verified domain can't be removed either. Carla's colleague falls under that second rule.